**Q: My sync job resends each Slack channel's current Claude Tag settings. If a channel stores `always_awake` but that mode isn't available there, will the resend fail on it?**

The reply mode won't be refused for availability in that case. The Claude Tag API returns `400` when you send `always_awake` or `thread` as `reply_mode` to a channel where that mode isn't available, unless the channel already stores that mode.

The `400` therefore applies when the mode is unavailable and differs from what the channel stores. One example is sending `thread` to a code channel (a channel started from a parent channel) that stores `automatic`, since `thread` is never available there. The API is in beta and limited to Claude Enterprise organizations.